# How to Roll Back an Organization-Owned Plugin with the Claude Platform's Plugins API

These steps use the beta organization Plugins API to serve members an earlier version of a Plugin that the organization owns. The last step cannot currently be reversed, so read to the end first.

**1. Find the candidates.** Call `GET /v1/organizations/plugins/{plugin_id}/versions`. The response lists the Plugin's versions, newest first.

**2. Look at one version.** `GET /v1/organizations/plugins/{plugin_id}/versions/{version}` retrieves a single version, either the one with a given ID or the Plugin's newest.

**3. Check the files.** Adding `/content` to that path, as in `GET /v1/organizations/plugins/{plugin_id}/versions/{version}/content`, downloads the version's `.zip` archive exactly as stored. For Plugins from members' personal plugin marketplaces, such downloads can be recorded on the Compliance API activity feed.

**4. Weigh the effect on later uploads.** Normally, Create Plugin Version (`POST /v1/organizations/plugins/{plugin_id}/versions`) takes the new version's files and makes that version the one members are served. The exception is a Plugin whose served version has been pinned, meaning fixed to a chosen stored version. Rolling back with Update Plugin creates exactly that condition.

**5. Switch the served version.** Call Update Plugin, `POST /v1/organizations/plugins/{plugin_id}`, to choose which stored version members receive. From then on the served version is pinned. Versions uploaded later through this API are still stored, but they stop changing what is served. Neither the API nor claude.ai currently offers a way to undo the pin.